Consider a help feature built on the Claude API whose users send one-line questions in one moment and knotty problems in the next. The easy messages should return quickly and the hard ones should get proper reasoning, without the developer assigning a thinking-token budget. Claude handles this by determining, request by request, whether to think at all and how long to continue. The feature is called adaptive thinking.